At an online furniture retailer, the platform team reads every Kubernetes manifest before it reaches the cluster. A developer connecting Claude to the internal inventory MCP server has to hand them something to read without installing anything.

The Anthropic Helm chart for MCP tunnels (research preview on Claude Platform) can be rendered to a file first. He begins by fetching the chart's default values:

```bash
helm show values \
  oci://us-docker.pkg.dev/anthropic-public-registry/charts/mcp-tunnel \
  --version 2.1.0 > values.yaml
```

After editing `values.yaml` to set authentication and routes, he renders the manifests:

```bash
helm template mcp-tunnel \
  oci://us-docker.pkg.dev/anthropic-public-registry/charts/mcp-tunnel \
  --version 2.1.0 \
  -n mcp-tunnel \
  -f values.yaml > rendered.yaml
```

The team reviews `rendered.yaml` under its own vetting practices, and `helm install` comes afterward. Both commands apply whether the deployment uses programmatic access or manual provisioning.